**`server/discover` and the Tasks extension**

`server/discover` returns a Model Context Protocol server's capabilities, and it is where the server advertises support for MCP Tasks, the extension for asynchronous, long-running operations. The server lists `io.modelcontextprotocol/tasks` with an empty object under `capabilities.extensions` in the result, as in this response:

```jsonc
{
  "jsonrpc": "2.0",
  "id": 1,
  "result": {
    // Other fields...
    "capabilities": {
      "extensions": {
        "io.modelcontextprotocol/tasks": {},
      },
    },
  },
}
```